The Claude changelog describes a feature in which Claude manages work on a user's behalf. The user's part is to describe what needs to get done. Claude then handles four things that the entry lists in this order: it scopes the work, runs parallel threads, reviews, and assembles.